`slack_workspace_id` and `slack_channel_id` are filters on the Python SDK's channel list in the Claude Tag API (beta, Claude Enterprise organizations only). They take Slack's own IDs. The channel that comes back has an ID starting with `slch_`, which is the one that updates to Claude's channel settings are sent to, so save it.

```python
client = anthropic.Anthropic()

page = client.beta.organization.claude_tag.slack_channels.list(
    slack_workspace_id="T01ABCD2EFG",
    slack_channel_id="C05HJKL6MNP",
)

for channel in page.data:
    print(channel.id)
```